One session of a newsroom's archive-search agent turned out far more expensive than the rest, and the tools editor would like to ask whoever launched it what they were trying to do. A message to the whole staff channel got no reply.

The agent runs on Claude Managed Agents (beta), so the Claude Console has the answer. The Sessions page at `platform.claude.com/sessions` lists every session in the workspace with its status, agent, token usage, cost, creator and creation time. The **Created by** column shows who started each session.

The editor finds the costly row, reads **Created by**, and can then select the session to open it in the session viewer and see what the agent did. The session viewer is in beta and is accessible only to Developers and Admins.